# The Slack side of the Managed Agents bridge: questions and answers

These answers cover the Slack × Claude Managed Agents bridge in Anthropic's `claude-quickstarts` repository.

**Which scopes does the Slack app need?**
It needs the Bot Token Scopes `app_mentions:read` and `chat:write`, set under OAuth & Permissions. Direct messages also require `im:history`.

**Which Slack values go into the environment?**
There are two. After Install to Workspace, the token that begins with `xoxb-` goes in `SLACK_BOT_TOKEN`. The Signing Secret, found on the Basic Information page, goes in `SLACK_SIGNING_SECRET`.

**The scopes are set, yet the bridge logs nothing. Where do I look?**
An empty log means that Slack's requests are not arriving. When ngrok is the tunnel, its request log shows what came through:

```bash
curl localhost:4040/api/requests/http
```

If it lists no POSTs to `/slack/events`, either Event Subscriptions was not saved or Socket Mode is on.

**How does the bridge recognise a repeated Slack delivery?**
Slack retries with the same `event_id`, which sits inside the request body, and the bridge dedupes on it.

**Is the Anthropic webhook deduped the same way?**
It is also deduped, but on a different field and with a condition on timing. Anthropic retries failed deliveries with the same top-level `event.id`. That id should be marked handled only once handling has finished. If the first attempt threw an error, the retry has to be processed or the agent's reply is lost.